**For my cost forecast I treated every request in a Claude Message Batches API job as a cache read, since they all open with the same grading rubric. Is that a safe assumption?**

No, leave room for misses. Prompt caching, which lets the Claude API resume from a prompt prefix it has already cached, does work with Message Batches API requests, so caching the rubric is reasonable. The hits, however, are provided on a best-effort basis. Batch requests are asynchronous: they can be processed concurrently and in any order, so sharing a prefix does not guarantee that a given request reads it from the cache. To see what really happened, check `cache_read_input_tokens` and `cache_creation_input_tokens` in the API responses. The 1-hour cache can help raise the hit rate.